On his first week as product counsel, a lawyer is handed new landing page text and told that the team's legal plugin can check it for risky claims. He needs to know what to type. In the `product-legal` plugin of Anthropic's claude-for-legal repository, the marketing-claims-review skill is invoked with the plugin name and the skill name joined by a colon, followed by the material to review:

```
/product-legal:marketing-claims-review
[paste landing page copy]
```

The skill's argument hint reads `[paste copy, or file path]`, so he has two choices. He can paste the copy directly after the command, or, if the text is saved in a file, he can give the path to that file instead. The skill then reviews the copy for claims that need substantiation, reframing or cutting.